**Q: zero data retention + `claude-mythos-5-1` or `claude-fable-5-1`: supported?**

Not unless Anthropic expressly authorizes it. Claude Fable 5.1 and Claude Mythos 5.1 launched on September 1, 2026 with a requirement for 30-day data retention, and neither model was made available under zero data retention without that express authorization from Anthropic.

The rule wasn't new with the 5.1 models. It is the same one that applies to Claude Fable 5, so moving from Claude Fable 5 to Claude Fable 5.1 doesn't change the retention requirement. If your organization operates under zero data retention, get Anthropic's authorization before planning around either model.